**Combining organization, user, and project instructions**

An organization, an individual user, and a project can each give Claude Code persistent instructions, and all of them reach Claude's context together. The file used at every level is CLAUDE.md. An organization supplies it as managed policy, a user writes `~/.claude/CLAUDE.md`, and a project uses `./.claude/CLAUDE.md` or `./CLAUDE.md`. Discovered files are joined one after another instead of replacing each other, with the broadest scope first and the most specific last.